Getting an agent to produce some answer is trivial, and the Claude Agent SDK workshop (anthropics/agent-sdk-workshop, Python) cares about the right answer when the tempting one is mistaken. Case A-2201 in the account-intelligence breakout shows the idea: usage metrics look healthy, yet the executive sponsor has just left, so "easy renewal" is the wrong call. Authors of a new breakout, a use-case exercise under `02-breakouts/`, are expected to build in a trap of this kind. The step comes after filling in `config.py` and is called designing an edge case.